# How to separate API failures from refused tool calls in Cowork

When a Cowork task stalls, an API request to Claude may have failed, or a tool call may have been refused permission. Cowork's OpenTelemetry export logs these as different events. Monitoring is available on Team and Enterprise plans, after an admin sets an OTLP endpoint under **Organization settings > Data and privacy**.

1. **Collect the session's events.** Filter by `session.id`, then order by `event.timestamp`. Use `event.sequence` for events that share a timestamp.

2. **Look for `api_error`.** Cowork emits it when an API request to Claude fails. Read `error` for the message, `model` for the model used, `duration_ms` for the request's length in milliseconds and `speed` for `"fast"` or `"normal"`. The `attempt` number shows where a retried request stood.

3. **Sort the errors by kind.** `status_code` is a string. It holds the HTTP status code, or `"undefined"` when the error wasn't an HTTP error, so compare it as text.

4. **Look for `tool_decision` events with `decision` set to `"reject"`.** This event is logged whenever a tool permission decision is made, and the only other `decision` value is `"accept"`.

5. **Read where the decision came from.** The `source` attribute takes one of six values: `"config"`, `"hook"`, `"user_permanent"`, `"user_temporary"`, `"user_abort"` or `"user_reject"`.

6. **Identify the tool.** A `tool_name` of `mcp_tool` is a literal placeholder for a tool from an MCP server, such as a connector. The exception is an MCP tool that replaces a built-in tool like `Bash`, which is logged under the built-in name. To tell them apart, check `tool_source`: built-in tools report `"builtin"`, and MCP server tools report `"mcp"` or `"sdk_host_builtin_mcp"`.